An API connector may authenticate with API keys, bearer tokens, OAuth or a method specific to one vendor. Designing that authentication on a least-privilege basis, with no real secrets shared along the way, is the purpose of one skill in the Claude marketplace plugin API Connections - Automations.app. That skill is called `api-auth-method-mapping`.